An educator using AI makes one move at the start and another at the end. Upfront, they settle what is right to give to AI and what stays with them. Afterward, they accept responsibility for whatever the AI returns. Claude Academy's AI Fluency for K-12 Educators course names this pairing the Delegation-Diligence loop and describes it as the outer loop, because it surrounds each AI interaction. The first move, handing off, is Delegation. The second, validating and owning the output, is Diligence.